Anthropic's Corporate Counsel Plugin (`corporate-legal`) has three guardrails, according to its README. First, citations are tagged by source, so the lawyer can tell which ones came from a research tool and which ones need checking. Second, privilege markers are applied conservatively "so nothing waives by accident." Third, consequential actions, which the README lists as filing, sending and executing, are gated behind explicit confirmation.